**Our MCP servers live on an internal network. Can Claude reach them?**

Yes, through MCP tunnels. MCP stands for Model Context Protocol, and an MCP tunnel connects Claude to MCP servers that sit inside your organization's private network. MCP tunnels became generally available on Claude Enterprise, so on that plan they are a general-availability feature rather than a beta. If your company uses Claude Enterprise and runs an MCP server on its private network, an MCP tunnel is the feature built for connecting Claude to that server.